It is late on a Friday, and Noor, an on-call platform engineer at a Claude Enterprise organization, wants a quick look at what was recently published for a Plugin. She has a terminal and no wish to write a program.

A single curl command against List Plugin Versions, in Anthropic's Plugins API, does the job:

```bash
curl https://api.anthropic.com/v1/organizations/plugins/$PLUGIN_ID/versions \
    -H 'anthropic-version: 2026-10-21' \
    -H "Authorization: Bearer $ANTHROPIC_API_KEY"
```

`$PLUGIN_ID` holds the Plugin's `plugin_`-prefixed ID. `$ANTHROPIC_API_KEY` must be an Admin API key with the `read:plugins` or `read:org_audit` scope, or a Compliance Access Key with `read:compliance_org_data`, a scope accepted only while the Compliance API is enabled. The `anthropic-version` header is needed because the command leaves out the optional `anthropic-beta: ce-plugins-2026-09-01` header. Versions come back newest first, 20 per page by default.